**Same issuer registered by two workspaces in our product. Which one gets the Claude auto-connect sign-in?**

Neither, unless `aud_tenant` picks one. In Enterprise Managed Auth for Claude connectors (auto-connect, on Team and Enterprise plans), each customer workspace, meaning a tenant in your product, registers the issuers it trusts, and `aud_tenant` is the tenant ID that names a workspace. When several workspaces have registered the `iss` of an identity assertion, the signed JWT Claude presents, and no `aud_tenant` selects one of them, your authorization server must refuse the assertion.

A second rule applies when `aud_tenant` is present. If it names a workspace that hasn't registered that `iss`, refuse the assertion, even if some other workspace trusts the issuer. Include both refusals in your pre-launch tests.